Raj administers software for a mid-size law firm. Lawyers there will be installing community skills, and he wants unapproved publishers blocked outright, not merely flagged with a warning.

The Legal Builder Hub plugin from Anthropic's `claude-for-legal` repository gives him an admin-controlled allowlist:

```
~/.claude/plugins/config/claude-for-legal/legal-builder-hub/allowlist.yaml
```

The file declares which registries, publishers and MCP connectors community skills may use. The hub checks it before the installer reads any third-party content.

There are two modes. The default, `permissive`, warns on anything that is off the list. The other, `restrictive`, refuses it, and it is the mode recommended for firm or enterprise deployments. Since the default only warns, Raj has to switch the file to `restrictive` to get the blocking he wants. The schema is documented in `skills/skill-installer/references/allowlist.md`.